To find out whether a given Claude model can be used in a given AWS Region through Amazon Bedrock, look for the listing that breaks Claude model availability down by Region. That listing lives in the Amazon Bedrock user guide. Anthropic directs people who ask which AWS Regions carry which Claude models on Amazon Bedrock to that guide for the answer.